# Lab notebook: four results from one test session behind `cma-egress`

**Setup.** A self-hosted Claude Managed Agents deployment on Kubernetes has its egress gateway turned on. That proxy, `cma-egress`, sits between the sandboxes and the internet and inserts real secrets into agents' requests. The vault holds an environment variable credential named `GITHUB_TOKEN` that lists `api.github.com`, and the session was created with that vault.

**Result 1: the variable.** The agent ran `printenv GITHUB_TOKEN`, and the output began with `cma_ph_`. That is the expected placeholder. The real token appears only at the gateway, once a command sends the placeholder in a header to a host that the credential lists.

**Result 2: everything returned `503`.** No request succeeded, whatever the destination. The likely explanation for that pattern is a cluster network that rewrites pod addresses, which kube-proxy does under `--masquerade-all`. A pod's address is how the gateway knows which sandbox is calling, so it has to reach the gateway unchanged. On this cluster, the errors ended when the rewriting was stopped.

**Result 3: the end-to-end call.**

```bash
curl -sS -H "Authorization: Bearer $GITHUB_TOKEN" https://api.github.com/user
```

GitHub answered with the profile of the account that owns the token. Since the sandbox sent only the placeholder, this response demonstrates that the gateway substituted the real value.

**Result 4: a download returned `403`.** The agent tried a host that nobody had listed, and the gateway refused the request. The remedy has two parts. First, add the exact public hostname, without wildcards, to the server's `egress.allowed_hostnames`. Second, apply the change: Kubernetes uses the procedure for applying a change to the settings file, and a Docker Compose stack uses `docker compose up -d`.